**Q: I thought errors in a computer toolset just went back to Claude as text. Why did `ToolsetUsageError` kill my whole run?**

That error is addressed to you as the developer. In the Anthropic Python SDK's beta computer toolset (`computer_toolset_20260801`), a `ToolsetUsageError` signals a mistake in your code or in your options, so it propagates and stops the run. What you remembered applies to `ToolError`, from `anthropic.tools`, and to other exceptions that a tool raises: the model reads their text and the run continues. When you see `ToolsetUsageError`, check your `BetaAbstractComputerToolset20260801` subclass and the options you passed to it, fix the mistake, and start the run again.